Priya maintains a small library and wants Claude to read and edit files in one checkout, but she does not want it running shell commands or fetching web pages. She had been declining permission prompts one at a time and worrying that an old settings file might loosen things.

Claude Code 2.1.248 (August 27, 2026) added a flag for this, `--restricted`. It removes the built-in tools that run commands or code, along with `WebFetch`, unless they are named in `--tools`. File tools are held inside the working directory, `bypassPermissions` is refused, and user, project and local settings files are ignored.

```bash
claude --restricted
```

The environment variable form does the same job:

```bash
CLAUDE_CODE_RESTRICTED=1 claude
```

If Priya later needs one of the removed tools, she names it in `--tools`.